**Q: Working in Go. Which value do I pass to list the company-wide channels that span our entire Slack Enterprise Grid?**

Pass the Grid's Slack org ID, which starts with `E`. The Claude Tag API (beta, Claude Enterprise organizations only) can store a channel shared with a whole Grid under that ID instead of a workspace's ID. Call List Slack Channels with the org ID in `SlackWorkspaceID`, the Go and C# name for `slack_workspace_id` (Java uses `slackWorkspaceId`, PHP `slackWorkspaceID`).

On each channel stored this way, the same org ID appears as `Slack.WorkspaceID` in Go and C#. The field is `slack.workspace_id` in JSON, `slack.workspaceId` in Java and `slack.workspaceID` in PHP.